A fund accountant has spent the morning adding one-time entries to close mismatches between his ledger and the blockchain. He is finished and wants the list of mismatches to reflect his work.

The `tres-recon-gaps` skill in the TRES Finance plugin for Claude Code calls those entries plugs and ends its workflow with a data collect. Once the user indicates that the plugs are finished, with words such as "done", "that's all" or "looks good", the skill tells Claude to run this mutation:

```graphql
mutation TriggerDataCollect {
  triggerDataCollect {
    success
    message
  }
}
```

The skill also allows an equivalent mutation, to be found by introspecting with `get_schema_summary` if needed. The purpose is to sync the updated state. After the mutation completes, the skill has Claude tell the user: "Data collect triggered — TRES will now sync the latest on-chain balances. The reconciliation gaps should update shortly."